Can a team promise a specific saving on its Claude API bill before testing the change on its own workload? It cannot, since validation on the project is the only thing that makes a savings figure true for that project. What the team can take beforehand is a direction and an approximate size, with no guarantee attached, and that is what Anthropic's published cost-optimization measurements provide.